Commuters using a bike-share app ask which of three nearby docks has a free bike. `claude-haiku-5-5` requests all three counts in one Claude API turn, yet the Python backend awaits each lookup before starting the next, so the delays add up.

Parallel tool use leaves execution to the developer, and concurrent execution is allowed, with `asyncio.gather` or `Promise.all`. Independent, read-only operations such as dock counts are usually safe to run in parallel for lower latency. Here `tool_uses` is the list of `tool_use` blocks from the response, and `run_tool` is the app's own async function:

```python
outputs = await asyncio.gather(
    *(run_tool(t.name, t.input) for t in tool_uses)
)
tool_results = [
    {"type": "tool_result", "tool_use_id": t.id, "content": out}
    for t, out in zip(tool_uses, outputs)
]
```

The results go back in one user message. Unlocking a bike has side effects, so that call might be better run sequentially.